A Zoom cloud recording's download URL comes from the recording files in a recordings response and is fetched with an access token, according to the REST API recordings reference in the Zoom plugin of Anthropic's knowledge-work-plugins repository.

```bash
# Get download URL from recording files
GET {download_url}?access_token={token}
```

The reference notes that download URLs require authentication.